Sellers on a vintage-clothing marketplace photograph each garment and then type out a description by hand. The developer would like to automate the typing, and the design team also asks for a cleaned-up product picture to come back in the same call.

Claude Fable 5.1 (`claude-fable-5-1` on the Claude API) handles the first request and not the second. It accepts text and images as input, and it produces text only.

For descriptions, the app sends the garment photo together with written instructions, such as a request for the color, cut and visible wear, and Claude Fable 5.1 replies with words that can fill the listing. The edited picture has to come from some other tool, since Claude Fable 5.1 does not output images. The model can still write a text list of suggested photo fixes for the seller.